**Delete bundle**

**Delete bundle** is a menu item on a bundle's page in Claude Tag, the Claude app for Slack, where a bundle holds credentials. Choosing it revokes the bundle's credentials everywhere the bundle applied. Memory, routines, and transcripts are not removed. Running sessions may keep a revoked credential for a short window before the change propagates. If the deleted bundle was a channel rule's only bundle, the rule's environment goes too.